# How to draft recovery instructions for the Inference hooks standing message

When an Inference hooks AI security server (the HTTPS service a Claude Enterprise organization uses to allow or deny governed prompts) denies a request, the user sees the server's `deny_reason` followed by a standing message that administrators configure. Recovery differs by app, so short per-app instructions are worth preparing.

**1. State the claude.ai rule.** For claude.ai, Claude Desktop and the mobile apps: "Edit the blocked message or one before it, or begin a new chat. Don't send a fixed version as a new message." Add that on the web and in Claude Desktop, attachments are sent again with the edit unless removed.

**2. Give Claude Code users the commands.** They run:

```
/rewind
```

They pick the prompt that first introduced the content, choose **Restore conversation** if asked, and edit or clear the prompt that reappears in the input field. To start over, they run `/clear`.

**3. Put the Claude Tag steps in order.** In Slack, the denied message is edited first, or deleted if it is a reply. Only then does the user send this by itself, in the thread or at the channel's top level, wherever Claude was answering:

```
@Claude !restart
```

The order matters because the new session rereads whatever messages remain in Slack.

**4. Explain voice mode somewhere else too.** A denial in voice mode usually ends the voice call with a general error message, and the deny reason isn't displayed. Tell users about this ahead of time. Prompts and tool calls in voice mode do go to your endpoint, but a small share of tool calls doesn't, so Inference hooks shouldn't be your only control for voice.